**Node.js: writing Claude's sandbox files straight to the project folder**

*The Claude API code execution tool runs in an isolated container, so I figured its filenames are harmless. My TypeScript service saves each download under whatever name it arrives with, in the working directory. Fine?*

No. The isolation covers Anthropic's container, and your disk is outside it. A filename containing directory segments such as `../` could place a file somewhere you never intended, which is a path traversal attack. Always strip the name with `path.basename()` before writing (`os.path.basename()` in Python), and send the files to a dedicated output directory.

```typescript
import path from "path";

const outputDir = "./claude_outputs";
const safeName = path.basename(downloadedName);
const target = path.join(outputDir, safeName);
```

Here `downloadedName` is the filename your code received with the download.